**Checking every Bash command in Claude Code with a project script**

Suppose a project has a Node script that should inspect each Bash command before Claude Code runs it, and no command should run if that script fails. The setup is a command hook in `.claude/settings.json` with the matcher `Bash`, the program `node`, and the script path in `args`. The event it belongs under is `PreToolUse`, and the field that turns a script failure into a block is `"onFailure": "block"`, available since v2.1.295.

```json
{"hooks": {"PreToolUse": [{"matcher": "Bash", "hooks": [{"type": "command", "command": "node", "args": ["${CLAUDE_PROJECT_DIR}/.claude/hooks/check-command.js"], "onFailure": "block"}]}]}}
```